After a company-wide migration, an IT administrator at a logistics firm on an Enterprise plan notices that the contractors' mockups never arrived in Claude, although the staff designers' work did. The contractors have a different custom role.

When work moves from standalone Claude Design to Claude on an Enterprise plan with custom roles, the owner's role decides whether it moves. Each project owner's role needs Artifacts. Someone who owns a design system also needs Design systems in their role. In an organization with the HIPAA-ready configuration, each project owner's role needs Design too.

If a role lacks something, that person's projects and design systems stay in the standalone version until the role is fixed. The administrator adds the missing permissions in the role editor, then clicks "Move what's left" on the Artifacts page before the standalone version closes on December 14, 2026.